A print shop's quoting system is written in C# and already references the `Anthropic` package. The shop now wants job descriptions summarized by Claude Opus 4.6 through Amazon Bedrock's `bedrock-runtime` endpoint, so the developer has to add Bedrock support without upsetting the existing reference.

The package to add is `Anthropic.Bedrock`, at a fixed version:

```bash
dotnet add package Anthropic.Bedrock --version 0.14.1
```

It predates API version `2026-10-21`, which Claude models numbered 4.6 or lower don't support on Bedrock. Two constraints come with it. The project's `Anthropic` package must stay below version 13. The region must be supplied through the `AWS_REGION` environment variable, since version 0.14.1 can't use the region from the AWS configuration file.

Anthropic's example for listing available models needs one more package, AWS's Bedrock client, installed with `dotnet add package AWSSDK.Bedrock`.